Valentine's week is over, and a florist's delivery-planning agent no longer needs a second model to review its routes. The developer deletes that part of her configuration file and pushes the rest as an update, yet new sessions keep running consultations.

Her agent in Claude Managed Agents (beta) already has the `multiagent_20261001` type. On such an agent, any multiagent setting that an update omits keeps its stored value, so leaving out `advisor` keeps the advisor model in place. Removal has to be explicit:

```json
{
  "multiagent": {
    "type": "multiagent_20261001",
    "advisor": { "type": "disabled" }
  }
}
```

The same rule saves her some work, because `subagents` and `workflows` can stay out of this update and retain their current values. The one-time move from `coordinator` behaves differently: that update replaces the whole block, and omitted settings fall back to their defaults.